**Timeline: Availability of Anthropic's Message Batches API in 2024**

The Message Batches API is Anthropic's way of processing large numbers of Claude queries asynchronously and at lower cost, for work that is not time-sensitive. Its availability changed between two dates in late 2024, and the status differed across the Anthropic API, Amazon Bedrock and Google Cloud's Vertex AI.

**October 8, 2024: launch**

- Anthropic announced the Message Batches API as a Claude Platform product.
- On the Anthropic API, it opened in public beta that day.
- Three models were supported in the beta: Claude 3.5 Sonnet, Claude 3 Opus and Claude 3 Haiku.
- Customers who used Claude in Amazon Bedrock could already use batch inference.
- Batch processing for Claude on Google Cloud's Vertex AI was not yet offered, and Anthropic described it as coming soon.

**December 17, 2024: update**

- Anthropic said that the Message Batches API was Generally Available on the Anthropic API.
- The update repeated that customers using Claude in Amazon Bedrock could use batch inference.
- On Google Cloud's Vertex AI, batch predictions had become available in preview.

**What changed between the two dates**

Two of the three platforms moved forward. The Anthropic API went from public beta to General Availability, and Vertex AI went from "coming soon" to a preview. Anthropic's statement about Amazon Bedrock was the same on both dates. Each platform also had its own term in Anthropic's wording: the Message Batches API on the Anthropic API, batch inference on Amazon Bedrock, and batch predictions on Vertex AI.